**The scope of a session delete: independent resources versus session files**

Session delete in Claude Managed Agents (beta) leaves independent resources alone. Memory stores, vaults, skills, environments, and agents fall in that group, and files uploaded through the Files API are unaffected as well. Files that the session produced are treated differently: they are scoped to the session and are permanently deleted together with its filesystem. Download any of them worth keeping before the delete is sent.